**Q: If diligence turns up a required stockholder vote, what detail does the diligence-issue-extraction skill capture before passing it along?**

The skill, in the corporate-legal plugin of Anthropic's claude-for-legal repository, tells Claude to characterize four things: the action itself, the approval threshold, the statutory or charter source, and the timing constraint. The item then goes to the closing-checklist skill. The same treatment covers a wider group of corporate approvals for an M&A deal. The skill names §280G cleansing votes, required stockholder consents, required board resolutions, appraisal-rights notice periods and conversion mechanics, and it extends the category to any other corporate approval the deal needs to close.